**Just create workspaces as needed and sort it out later?**

*My instinct on Claude Platform is to spin one up whenever somebody asks and worry about structure afterward. Any reason not to?*

The recommended order is the opposite: decide how you'll organize workspaces before creating them. Three things should drive the plan, namely billing, access control and usage tracking needs. With the structure in place, configure spend limits and rate limits for the workspaces. Those guard against unexpected costs and keep resources fairly distributed, whereas a workspace with no limits set simply matches the organization's limits. Then revisit workspace membership periodically, checking that the people who still have access are the appropriate ones.